A cloud engineer at a hotel chain is connecting the staff's desktop assistant to Claude through the company's Microsoft account. While setting up the model he meets a choice between two places to host it, and he guesses that one of them takes Anthropic out of the picture.

Neither does. Microsoft Foundry offers Claude models in two hosting options, Hosted on Azure and Hosted on Anthropic, and he picks one when he configures the model deployment in Microsoft Foundry. Claude Desktop on third-party (3P), the mode of Claude Desktop that sends inference to a provider the organization configures, then uses that deployment.

Under both options, Anthropic operates the Claude models and handles conversation data as an independent processor for Microsoft. Use of Claude through Microsoft Foundry is subject to Anthropic's data use terms, whichever option he selects.